Most of the cost in Anthropic's knowledge-wiki quickstart comes from two kinds of agent, the ones that read the entire corpus. The quickstart, part of the anthropics/claude-quickstarts repository, turns a document set into a markdown wiki in a Claude Managed Agents memory store using several agent roles, including a lead agent, a resolver, an organizer and analysts. The two roles that read everything and account for the bulk of the spending are the extractors and the analyzers.